An innkeeper wants rooms to cost more over three festival nights, and separately says to lower the garden suite's rate without giving any dates. She wonders whether raising a price for a few nights changes it for good.

The pricing-promotions skill of the merchant agent in Anthropic's anthropics/commerce-agents repository lets the scope choose the tool. A move limited to particular dates or nights uses `stage_promotion`, and that includes a lift, so the festival increase goes there. `stage_price_update` moves the base price from now on. A directed move with no dates yet counts as a price update: the skill tells Claude to stage it now, write the assumption in its note, and offer to convert it into a date-bound promotion once the dates are in hand. The garden suite request follows that path and waits for her approval.